Beatriz does support engineering and relies on a Claude Code plugin whose connection failed earlier in the afternoon. Now she sees that Claude Code is not even trying to connect, and it shows this message:

```
Skipping connection (recent failure cached; retries automatically in 15 min, or edit the plugin config to retry now)
```

Claude Code has cached the recent connection failure and skips the connection for the moment. The pause is temporary, and she has two ways forward.

She can wait, since Claude Code retries automatically in 15 minutes without any action from her. She can also edit the plugin config, which makes Claude Code retry right away. Beatriz has a customer call in five minutes and needs the plugin before then, so she edits the plugin config instead of waiting.